**`ExternalKeys.New`, `Get` and `Update` (Anthropic Go SDK, beta)**

`client.Beta.Organization.ExternalKeys.New` creates an external key for the organization by sending an `anthropic.BetaOrganizationExternalKeyNewParams` body to POST /v1/organizations/external_keys. `Get` takes an `externalKeyID` and calls GET /v1/organizations/external_keys/{external_key_id}. `Update` takes the ID plus an `anthropic.BetaOrganizationExternalKeyUpdateParams` body and calls POST on that same per-key path. These three beta methods of the Anthropic Go SDK all return `*anthropic.BetaExternalKey`.

```go
client.Beta.Organization.ExternalKeys.New(ctx context.Context, body anthropic.BetaOrganizationExternalKeyNewParams) (*anthropic.BetaExternalKey, error)
client.Beta.Organization.ExternalKeys.Get(ctx context.Context, externalKeyID string) (*anthropic.BetaExternalKey, error)
client.Beta.Organization.ExternalKeys.Update(ctx context.Context, externalKeyID string, body anthropic.BetaOrganizationExternalKeyUpdateParams) (*anthropic.BetaExternalKey, error)
```